Zoom Mail's trash and batch message endpoints all use `write` scopes, according to the granular OAuth scopes reference in the Zoom plugin of Anthropic's knowledge-work-plugins repository. Moving an email to the TRASH folder uses `email:write:trash_msg`, and moving it out of TRASH uses `email:write:untrash_msg`. Batch delete of specified emails uses `email:write:batch_delete_msgs`, and batch modify uses `email:write:batch_modify_msgs`. All four are also listed with an `:admin` suffix.